**Q: In html-plan, can tapping a row in a call tree jump the reader to my claim about that bit of code?**

It can. Put `at="path:line"` on a level-3 `doc-claim`. Level 3 is the layer of an html-plan tree that answers "Where?" and shows the code. A tap on the call row that has the same `@ path:line` then opens that claim. Take this row in a `doc-calls` block:

```
+     POST /api/scheduled      @ web/src/api/scheduled.ts:9
```

It pairs with a claim carrying `at="web/src/api/scheduled.ts:9"`. A claim normally begins with a `<p>` that holds its text, but here the paragraph can be omitted. If the claim has no `<p>`, the file name becomes the claim.